One complete `input_json_delta` per member call is what a streaming client receives from the computer use and browser use toolsets in the Claude Messages API, so a member's `input` doesn't come in fragments. A request that declares either toolset must leave out the `fine-grained-tool-streaming-2025-05-14` beta header, since the API answers that combination with `invalid_request_error`.